Dynamic filtering is a feature of Claude's web search tool in `web_search_20260209` and later versions. On models that support it (Claude 4.6 and later, plus Claude Mythos Preview), Claude writes code and runs it against the search results before anything enters the context window, so only relevant content gets through. Basic web search works otherwise: each result is loaded into the context window, relevant or not. The filtering step lowers token use on requests that search heavily.